When a Java application adopts Claude API version `2026-10-21`, its Anthropic dependencies move as a group. If the build lists `anthropic-java-mcp` or `anthropic-java-foundry`, for example, those entries change to 3.0.0 at the same time as the core SDK. The rule also covers `anthropic-java-bedrock`, `anthropic-java-vertex`, `anthropic-java-aws` and `anthropic-java-google-cloud`. The core entry they pair with is `com.anthropic:anthropic-java` 3.0.0, the earliest Java SDK version that uses `2026-10-21`.